# Troubleshooting: Claude Code doesn't act on a saved instruction or note

**Symptom.** You put an instruction in a CLAUDE.md file, or expected auto memory (the notes that Claude writes for itself) to retain a correction, but Claude Code doesn't follow it.

**Check 1: Did the file load?** Open a new session and run:

```
/context all
```

Read the list under **Memory files**, which confirms whether a CLAUDE.md file loaded.

**Check 2: Where does the file sit relative to the working directory?** At launch, Claude Code loads the CLAUDE.md and CLAUDE.local.md files in the directory hierarchy above the working directory. Files with those names in subdirectories load on demand. If you start at the repository root, a file such as `packages/web/CLAUDE.md` isn't part of what loads at launch.

**Check 3: Is the note within the auto memory limit?** Auto memory loads only into sessions where auto memory is on. Even then, a session loads no more than the first 200 lines or 25KB of `MEMORY.md`.

**Check 4: Is the wording vague?** Both CLAUDE.md files and auto memory reach Claude as context. Neither one is enforced configuration. Adherence is more consistent when instructions are specific and concise, so "Run `npm test` before committing" works better than "Test your changes".

**Check 5: Must the action never happen?** Better wording improves consistency but still leaves the decision to Claude. To block an action whatever Claude decides, set up a PreToolUse hook instead of relying on an instruction.